**Q: Is there anything I can add to Claude that looks up Canadian mortgage rates?**

Yes. Ratehub Mortgage is a plugin in the Claude marketplace, listed at claude.com/marketplace/plugins/ratehub-mortgage, and its stated purpose is to "Find and compare Canada’s best mortgage rates." The listing page has an "Add to Claude" link for adding the plugin. Ratehub describes it as a way to compare the best mortgage rates in Canada in seconds, covering both fixed and variable rates. The plugin is built around the Canadian market, and the sample questions on its listing mention Ontario and B.C.